**Worked example: preparing for one sales call**

Consider a sales rep with a fifteen-minute customer call on the calendar. In Anthropic's description, given in its article "Building an AI-native revenue organization," sellers gather account context before every call, and that context is spread over multiple systems. The rep looks in the CRM (the customer relationship management system), reads email, goes through call recordings and checks Slack. Anthropic says this can mean thirty minutes of prep for fifteen minutes of conversation, or twice as long preparing as talking.

**One rep hands over the prep.** If the rep gives call prep to Claude, Anthropic says, that individual can save time every day.

**The whole team adopts it.** According to Anthropic, the benefits compound when adoption spreads from individual reps to the entire team.

**What sets the size of the gain.** Anthropic argues that the amount a sales organization gets out of Claude depends on what the organization has built around it. Two things count: which systems Claude can read and write, and whether Claude has the access and controls to take on more complex work. In this example, the first question is which of the four systems holding the account context Claude can reach.

**Where those choices are made.** Anthropic's guide of the same title places five setup decisions before the pilot begins: owners, connectors, IT and security, success metrics, and spend visibility.